Small business owners tend to quit partway through describing a task when the questioning resembles paperwork, according to Anthropic's Small Business plugin. To get the full details of a task without that drop-off, the plugin gives Claude written guidance on capturing the work before turning it into a skill. That guidance is the document "Capturing the Task", stored as `reference/capture.md` inside the `build-agent` skill in the anthropics/knowledge-work-plugins repository on GitHub.